**Syntax for attaching more than one middleware to an Anthropic SDK client?**

Supply all of them when you construct the client. Middleware here means your functions or interceptors that run before each request is sent and after each response arrives. With two called `first` and `second`, the forms are:

| SDK | At client creation |
|---|---|
| Python | `middleware=[first, second]` |
| TypeScript, Ruby | `middleware: [first, second]` |
| C# | `Handlers = [first, second]` |
| Go | `option.WithMiddleware(first, second)` |
| Java | `.addInterceptor(first).addInterceptor(second)` |
| PHP | `'middleware' => [$first, $second]` |
| Rust | `.middleware(first).middleware(second)` |

Java and Rust chain one call per middleware, while C# names the list `Handlers`. Registration order is execution order, so `first` wraps `second`.